**Text or tool call: what the model sends back to Claude Code**

Two kinds of response can come back when Claude Code interacts with the model to learn what a task needs. One is plain text. The other is a tool call, and Claude Code is the part that can execute it. This exchange makes up the context-gathering step of the agentic loop, which follows the user's prompt and comes before Claude takes action and verifies the results.